Retries mean that one Claude Managed Agents webhook event can reach your endpoint more than once. To avoid acting on it twice, record an identifier for each event, and answer repeats with an acknowledgement such as 204 while doing no further work. The value that stays constant across deliveries is the top-level `event.id`. This Python Flask fragment uses the event parsed by the beta method `client.beta.webhooks.unwrap()` and an application-owned set:

```python
if event.id in seen_event_ids:  # id is per-event, not per-delivery
    return "", 204
seen_event_ids.add(event.id)
```